**Q: I started the claude-quickstarts Autonomous Coding Agent Demo a few minutes ago and it looks frozen. Did something break, and how long is this whole thing supposed to take?**

An apparent hang in the first session is normal. The README of Anthropic's demo carries the warning "This demo takes a long time to run!" and gives timing for each stage.

In the first session, the initialization, the agent generates `feature_list.json` with 200 test cases. That takes several minutes and may appear to hang while the agent writes out all the features. Watching for `[Tool: ...]` output confirms that it is working. After that, each coding iteration can take 5-15 minutes depending on complexity. Building all 200 features typically requires many hours of total runtime across multiple sessions.